**Can a file name still appear in a Claude for M365 error report?**

A file name, skill name, connector name, error message, or failed tool's input can remain in an error report if it lands in a field the add-in does not list for removal. In the fields known to hold such text, it is stripped out before anything is sent. This applies to Claude for M365 users with a Claude account sign-in, and it follows from how the add-in filters its Sentry error reports: the filter recognizes fields by name and does not remove this text from unnamed ones.